A colleague asks Lucas, the help desk lead at a furniture manufacturer, what exactly a certain level of access to Claude lets a person do. Lucas would rather look up the real answer than guess from the title.

The Claude Platform Organization API describes this through RBAC Roles, each of which grants permissions. Three `GET` endpoints go from broad to narrow. List RBAC Roles lists the roles in the organization, Get RBAC Role retrieves one by ID, and List RBAC Role Permissions lists the permissions that a role grants:

```
GET /v1/organizations/rbac_roles
GET /v1/organizations/rbac_roles/{rbac_role_id}
GET /v1/organizations/rbac_roles/{rbac_role_id}/permissions
```

Lucas looks through the list for the role in question. The third endpoint, called with that role's ID in place of `{rbac_role_id}`, answers his colleague's question.